**How to set up the Chat SDK × Claude Managed Agents quickstart**

This quickstart, found at `managed-agents/chat-sdk` in anthropics/claude-quickstarts, pairs Vercel's Chat SDK with Claude Managed Agents to make a browser research analyst.

**1. Check the SDK version.** The project requires `@anthropic-ai/sdk` 1.0 or later, which it needs for `event_deltas` and `accumulateManagedAgentsEvent`. Token-preview streaming is also gated per organization while the 2026-07-01 update rolls out.

**2. Provision the agent once, then start the server.**

```
npm run setup
npm run dev
```

The first command is one-time agent provisioning. After the second, open `http://localhost:3000`.

**3. Know the order Claude is told to follow.** The project's `CLAUDE.md` instructs Claude, when asked to set the project up, get it working or debug it, to invoke the `/claude-api` skill first. That skill loads the Managed Agents API reference and serves as the source of truth for any SDK call, so field names are not to be guessed. Claude is then to read `./skill.md` and walk the user through it step by step. Extensions are offered only after the base bot works, through edits to `setup/agent-config.ts`, `setup/create-agent.ts` and/or `src/managed-agents.ts`.

**4. Use `skill.md` for trouble.** Along with an ordered checklist and a debugging table, it covers these gotchas:

- the awaited handler, and why fire-and-forget breaks on the web adapter
- preview reconciliation
- the `ownedSession` check on browser-supplied conversation IDs
- `getUser` as the single auth boundary for all four API routes
- the never-stored card and its strict client-side validation
- the streaming org gate
- proxies reaping the held response